**I keep a hard-coded table of token limits for each Claude model, and it's a pain to maintain. Can my code ask the API instead?**

It can, through the Models API. Since March 18, 2026, both of these endpoints return model capability fields:

```
GET /v1/models
GET /v1/models/{model_id}
```

The added fields are `max_input_tokens`, `max_tokens`, and a `capabilities` object. With them, your code can query the Claude API to discover what each model supports. Call `GET /v1/models` to cover the list of models, or `GET /v1/models/{model_id}` when you care about a single one, and read the limits from the response in place of your table.